**Retrying the same note gets nowhere**

"Also check outdoor venues," a wedding planner types after interrupting her assistant, which was comparing hundreds of caterers and halls. The app's request fails with a 400, and the developer's retry loop fails the same way each time.

The assistant is a Claude Managed Agents session (beta), and its comparison is a workflow run, a background job spread over many agent threads. The session is `idle` with `requires_action`, which happens when no thread is working and a thread waits on the client. In that state a `user.message` returns 400.

The app should hold the planner's note, answer every waiting tool call, and only then send the message. Calls that ask for confirmation take a `user.tool_confirmation`, and allowed custom tool calls take a `user.custom_tool_result`. One exception exists: a session with async tools can accept the message while calls are open.